The owner of a small bakery is working through a payroll question and remembers support tools that asked a fixed series of branching questions. His back-office platform, Rippling, has moved away from that design. Rippling serves small businesses and is a customer of Decagon, the customer support platform that builds AI agents on Claude.

According to Anthropic's Decagon case study, Rippling replaced its automated decision-tree logic, meaning preset branches of questions and answers, with a Claude-powered agent. The agent guides clients through complex HR and payroll processes while ensuring compliance with local regulations. For the bakery owner, this means the help with his payroll process comes from an AI agent in place of the earlier decision tree.